A vice president at an advisory firm is running a company sale. She must work out who might buy, whether a deal would raise or lower an acquirer's earnings, how to tell bidders to submit offers, and what is due next on each live mandate.

Four skills in the investment-banking plugin of Anthropic's Claude for Financial Services support this execution work, and each has a slash command with the same name as the skill. `/buyer-list` runs buyer-list for the strategic and financial buyer universe. `/merger-model` runs merger-model for accretion/dilution M&A analysis. `/process-letter` runs process-letter for bid instructions and process correspondence. `/deal-tracker` runs deal-tracker to track live deals, milestones and action items.

Nothing in the repository constitutes investment, legal, tax or accounting advice, and its agents do not execute transactions.